**Just saved your bucket? Send tests only**

Hold back sensitive data right after choosing a bucket for an Enterprise Frontier Safeguards (beta) workspace on Claude Platform. Send test requests, wait for a first new object under `slab/` or `safeguards-data/slab/`, then wait 10 more minutes. The reason is that Anthropic-managed storage might receive Sealed Safety Data (encrypted prompts, responses and model reasoning) until your **Sealed Safety Data storage** selection takes effect. Neither a new workspace nor an organization's Legacy Zero Data Retention (ZDR) arrangement removes that possibility, unless the workspace already exists on **Legacy ZDR** and this is its first bucket.